Identifying who created an object in the API keys resource of the Claude API's beta organization API takes two pieces of information: what kind of actor it was, and which one. The kind is recorded in `type`, whose allowed values are `"service_account"` and `"user"`. The specific actor is recorded in `id`, a string. These two fields form the `BetaAPIKeyCreatedBy` object.